**Where MCP specification and SDK matters go**

Matters concerning the SDKs for the Model Context Protocol (MCP) are referred to github.com/modelcontextprotocol, and matters concerning the specification itself are referred to the GitHub repository modelcontextprotocol/specification. Both referrals appear under the heading "What This Does NOT Cover" in the README of anthropics/claude-ai-mcp, the communication hub for MCP integration in Claude.ai, which treats the two subjects as outside its scope.